**Triage sheet: routing incoming requests to Inference hooks or the Compliance API**

An administrator of a Claude Enterprise organization may receive requests for both features from the same people, since each one serves security, legal, and compliance teams. The sorting test is timing. A request about preventing something from reaching the model belongs to Inference hooks, which ask the organization's AI security server (an HTTPS service run by the organization or its vendor) for an allow or deny verdict before inference. A request about examining what already happened belongs to the Compliance API.

| Incoming request | Route to | Reason |
| --- | --- | --- |
| "Reject prompts that use a model outside our allowlist." | Inference hooks | The rule has to act before inference runs. |
| "Export chats and session transcripts." | Compliance API | Both are retrievable after the fact. |
| "Pull projects and users for an audit." | Compliance API | Both are among its data types. |
| "Show us earlier activity and files." | Compliance API | These are records of past events. |
| "Deny an upload based on its Microsoft Purview sensitivity label." | Inference hooks, with file checks (beta) | A `file` event fires before a covered file is stored. |
| "Check every file that reaches Claude by any route." | Explain the limit | File checks cover only some uploads on claude.ai. |
| "Redact part of a prompt and let it through." | Explain the limit | Verdicts are allow or deny; rewriting and redaction aren't supported. |

Rows two through four together name everything the Compliance API retrieves for audit and export: activity, chats, files, projects, session transcripts, and users.

When routing to Inference hooks, tell the requester that real-time verdicts reach only governed requests, which are the inference requests behind a user's conversation or session, and files that a file check covers.